KoalaFix, the shared memory connector in the Claude marketplace, makes two kinds of information visible to a software team. Facts in its memory show who checked them and when the check took place. Agents connected to it can also see who is working on what. KoalaFix is meant for teams that use more than one AI tool and want those tools to share one memory.